The DoubleVerify plugin is listed in the Claude marketplace, where it carries a Beta label. Its listing describes it as the single plugin for all DoubleVerify agentic capabilities. DoubleVerify is abbreviated DV throughout the listing, which says the plugin connects users to four things: DV campaign performance data, insights, recommendations and workflows.